**Handling 404, 429 and other Claude API errors in C# and Java**

A program that reacts differently to a missing resource (404) and a rate limit (429) catches those two cases before its general clause. With the Claude API Java SDK, the order is `NotFoundException`, `RateLimitException`, then the base class `AnthropicServiceException`. The C# SDK prefixes the specific names with `Anthropic` and ends on `AnthropicApiException`:

```csharp
try
{
    // Claude API call
}
catch (AnthropicNotFoundException)
{
    // 404
}
catch (AnthropicRateLimitException)
{
    // 429
}
catch (AnthropicApiException)
{
    // other API errors
}
```